After her design agency was acquired, Hannah, an Owner in the buyer's Claude organization, tried to link the agency's Slack workspace to it. The attempt was refused because the workspace was already connected to a different organization.

Claude Tag, which runs `@Claude` in Slack, allows a workspace only one pairing to a Claude organization at a time, and the agency's old organization still holds it. To move the pairing, an Owner in that old organization must disconnect the workspace first. Until then, Claude Tag keeps refusing Hannah's new pairing. After the disconnect, she can pair the workspace through **Connect new** on the **Slack** page. Once the pairing has moved, changes that the previous organization's admins make in their settings no longer reach that workspace.